**Recorded actuals in rfq-to-quote**

Recorded actuals do not exempt a line from step 7, the design step of the rfq-to-quote skill in Claude for Manufacturing, where an internal CAD model of the part is built. The skill places actuals at rung 2 and treats the model as the cross-check that tells the estimator whether the actuals are believable. It singles out actuals marked `probable_standard`, stating that they are not believable enough to skip the model.